**I only want to change how the computer use demo calls the API. Which file do I open?** *I'd rather not read the whole thing, though a quick map would help.*

Open `computer_use_demo/loop.py`. In Anthropic's computer use reference implementation (`computer-use-demo` in `anthropics/claude-quickstarts`), that file is the agent loop, the code that calls the Claude API and runs the tools. The rest of the map is short:

- `Dockerfile` defines the containerized environment.
- `computer_use_demo/tools` contains the implementations of the computer use tools.
- A web interface covers the container, the loop and the tools.

If the change you want is to use `computer_toolset_20260801`, the web interface handles it: choose a model that supports the toolset, such as `claude-opus-5-6`, then select the toolset under **Tool Versions** in the sidebar.